# Design note: why deny rules on Claude Platform on AWS should name their actions

**Goal.** Block all writes to workspaces and to encryption key registrations on Claude Platform on AWS, using an AWS IAM `Deny` on `aws-external-anthropic` actions.

**Rejected option: verb wildcards.** Denying `Create*`, `Update*`, and `Delete*` leaves gaps.

For workspaces, the write actions are `CreateWorkspace` (`POST /v1/organizations/workspaces`), `UpdateWorkspace` (`POST /v1/organizations/workspaces/{id}`), and `ArchiveWorkspace` (`POST /v1/organizations/workspaces/{id}/archive`). A workspace can be archived but never hard-deleted, so `Delete*` does not stop its retirement.

For customer-managed encryption key (CMEK) registrations under `/v1/organizations/external_keys`, `RegisterKey` and `DisableKey` fall outside all three wildcards.

**Chosen option: list each write action.**

```json
{
  "Effect": "Deny",
  "Action": [
    "aws-external-anthropic:CreateWorkspace",
    "aws-external-anthropic:UpdateWorkspace",
    "aws-external-anthropic:ArchiveWorkspace",
    "aws-external-anthropic:RegisterKey",
    "aws-external-anthropic:UpdateKey",
    "aws-external-anthropic:DisableKey"
  ],
  "Resource": "*"
}
```

The statement leaves the workspace reads untouched: `GetWorkspace` (`GET /v1/organizations/workspaces/{id}`) and `ListWorkspaces` (`GET /v1/organizations/workspaces`).

**Patterns to avoid when extending the rule.**

- Denying `*File` does not isolate the Files API. `ListFiles` escapes it, and case-insensitive matching sweeps in `CreateUserProfile`, `GetUserProfile`, `UpdateUserProfile`, and `DeleteUserProfile`. Write out `CreateFile`, `GetFile`, `ListFiles`, and `DeleteFile`.
- Denying `Get*` and `List*` does not block the Safety Cases API, which serves review of messages that automated safety monitoring flagged. Its action names begin with `Reveal` or `RespondTo`, and those two wildcards miss them in `Deny` and `Allow` statements alike. `AnthropicFullAccess` is the one managed policy containing them, so restricting its holders requires naming the actions.